**I run a small shop and, honestly, I don't have any impressive client numbers yet. When Claude drafts prospect emails for me with the small-business plugin, I assume it's supposed to just skip the results line instead of estimating something. Is that right?**

Yes. Anthropic's small-business plugin includes a skill called outreach-composer, and its instructions give Claude two options for any result figure in an outreach email: take the number from actual customer data, or drop the claim. Estimating a plausible percentage is not one of the options. The skill also covers your exact situation. When an owner has no comparable result to point to, the email should describe what the owner does, and it should not invent evidence to fill the gap.